`joinSession` is the call that makes a Flutter app join a session in the Video SDK example of the Zoom plugin for Claude, kept in the anthropics/knowledge-work-plugins repository. It is invoked on `zoom` and awaited. Its argument in the example is `joinConfig`, a `JoinSessionConfig` object that the app created in the previous step of the flow.

```dart
await zoom.joinSession(joinConfig);
```